**Q: I assumed a coordinator agent's sub-agents would each get their own sandbox and tighter policy under openshell-policy. Can I put a low-trust helper under a high-trust lead?**

Not with separate limits. In Anthropic's openshell-policy quickstart, sub-agents share the session's NVIDIA OpenShell sandbox, its token and its policy, so a helper has the same access as the agent coordinating it. A session that coordinates other agents is refused the same way as one with web tools: at admission, unless the profile accepts it.

The README's advice is to give different trust levels different sessions and different profiles. A profile is one kind of agent, with its own signed ceiling on network access.